Daniel, an operations manager at a travel booking firm, turned on activity recording for his company's Claude organization some time ago. He now wonders whether an automatic setup process could quietly switch it off, and he is thinking of adding a weekly calendar reminder to guard against that.

The setting he changed is the organization's Compliance Settings, which control the Compliance API and the capture of organization activity events. Automated provisioning never disables Compliance Settings, so that particular worry does not apply.

The Claude API offers an explicit way to turn the Compliance API off: a request to `POST /v1/organizations/compliance_settings` with `state` set to `disabled`.

```json
{"state": {"type": "disabled"}}
```

Even that deliberate request can be refused, with HTTP 400 and error code `compliance_api_in_use`, when the organization has a feature that requires the Compliance API.